Removing sessions from the Model Context Protocol (MCP) altogether, with explicit state handles taking their place, is what SEP-2567 proposes, in line with the Core Maintainers' sessions-vs-sessionless decision. Because that proposal addresses session management, the stateless MCP proposal does not. That second proposal is SEP-2575, "Make MCP Stateless" (created 2025-06-18, status Final), which at first included its own pair of RPCs for a logical session's lifecycle, named `sessions/create` and `sessions/delete`.